**PowerShell user here. Which encoding and quoting do I use when writing out the tunnel's two YAML files?**

Pipe both into `Set-Content -NoNewline -Encoding ascii`, but quote them differently. On Windows, the MCP tunnels quickstart for Claude Platform (research preview) builds the proxy config from a double-quoted here-string (PowerShell's multi-line string) that references your tunnel domain variable:

```powershell
@"
listen_addr: ":8080"
tunnel_domain: $env:TUNNEL_DOMAIN
tls:
  cert_file: /data/tls.crt
  key_file: /data/tls.key
routes:
  echo: http://hello-mcp:9000
"@ | Set-Content -NoNewline -Encoding ascii -Path config/mcp-proxy.yaml
```

Set `$env:TUNNEL_DOMAIN` to the domain from the Claude Console beforehand. For `docker-compose.yaml`, use the single-quoted form, opening with `@'` and closing with `'@`, followed by the same `Set-Content` flags and `-Path docker-compose.yaml`.